While drawing up test cases for a real estate agency's Android app with embedded Zoom calls, a QA tester notices that the passcode setting is filled in for some test meetings and blank for others. She wonders whether the blank ones are a configuration mistake.

They are not necessarily wrong. The Zoom plugin in Anthropic's knowledge-work-plugins repository has an Android Meeting SDK reference that lists `ZOOM_MEETING_PASSWORD` as the meeting passcode and marks it "Conditional". That differs from `ZOOM_SDK_KEY`, `ZOOM_SDK_SECRET` and `ZOOM_ROLE`, which the reference marks as required with a plain "Yes".

To check a given case, she can look at the two places the reference names for the value: the Zoom invite details and the Meetings API. Where one of them shows a passcode for the meeting, that value is what belongs in `ZOOM_MEETING_PASSWORD`.